**Q: Most of my clients hold a fair amount in private funds, and I'd assumed the Addepar connector for Claude only handles public securities. Am I stuck doing the alternatives side by hand?**

That assumption is mistaken. The Addepar MCP connector on the Claude marketplace is meant to help users understand alternatives exposure, and its listing names four areas: capital calls, distributions, NAVs (net asset values) and unfunded commitments. So you can ask Claude in plain language about the capital a fund has called, the distributions it has paid, its NAV, or the part of a commitment that remains unfunded. Two of the connector's tools refer to private funds by name: `get_private_fund_cash_movements` and `get_upcoming_private_fund_capital_activity`. The listing also says the consolidated household view includes both public and private investments.